A warehouse tool asks Claude for an XML stock report and passes the reply to a parser. Replies often open with a friendly introductory sentence, so the developer wrote code that deletes everything before the first angle bracket.

On Claude models that support it, prefilling handles this in the request itself. Prefilling means writing the start of the `Assistant` turn in the format you want. It bypasses Claude's friendly preamble and enforces your structure. After the `User` turn that asks for the report, the developer supplies this as the beginning of the `Assistant` turn:

```xml
<report>
    <summary>
```

The reply has now begun inside the XML, and Claude carries on from that point.

Model version matters here. Prefilling is not supported on Claude 4.6 and later models or on Claude Mythos Preview. On those, use system prompt instructions, or structured outputs on models that support it.